Reaching a new lead within minutes, by text or email, is the aim of one component in a Claude marketplace plugin. The outreach is sent through RingCentral, Twilio, Quo or the sales team's CRM (customer relationship management system), and follow-up tasks are created via Zapier in Pipedrive, HubSpot or Follow Up Boss. This can happen a single time or for each new lead. The plugin is Zapier for Sales, and the component is new-lead-follow-up.